**`fallbacks`: presence is fixed per thread, value is not**

`fallbacks` turns on server-side fallback, which lets another model answer in place of the requested one and works with message threads (beta) on the Claude API. The create request settles whether the field is present: every request of that thread must include it, or every request must omit it. Its contents are free to differ from one turn to the next. A continue request that introduces the field or removes it fails with a 400 error and the code `thread_fingerprint_mismatch`.